**I maintain an MCP SDK. Should I hold off until a SEP is Final before writing code? I also heard a SEP can't go Final until the SDKs ship it, which sounds circular.**

It isn't circular, because SDK implementations are not required for a SEP to reach Final. That is the rule in SEP-3398, the Model Context Protocol release cycle proposal accepted on 2026-10-14.

Waiting for Final is still later than the process intends. SDK maintainers should begin implementing as soon as a SEP is accepted. Early implementations and prereleases should send ambiguities and interoperability findings to the author, the sponsor, relevant Working Groups, and the Core Maintainers while the proposal can still be changed.